Before every restart of his company's Claude apps gateway, Viktor posts a chat message asking developers to pause Claude Code, fearing that responses will be cut off midway.

The gateway handles short requests itself through draining, which requires gateway v2.1.274 or later. When an orchestrator stops a replica with `SIGTERM`, as in a rolling restart or a scale-in, the gateway stops accepting new connections. Requests and streams already in flight may finish within a drain window, 25 seconds by default.

Anything still open when the window ends is closed, and the gateway logs a warning containing `drain window over after`. Viktor confirms that his image pins v2.1.274 or later, then searches the logs for that phrase after a restart to see whether any requests outlasted the window. His platform may cap the time further: Cloud Run stops an instance 10 seconds after `SIGTERM`.